**What a `search_result` block can share a user message with**

In the Claude Messages API, `search_result` is a content block that carries text from your own documents along with a `source` and `title` for Claude to cite. Placed directly in a user message, it can be combined with any other content block type, including `text`, image and document blocks. This freedom covers user message content only. A `tool_result` that holds search results must hold nothing else, and Managed Agents accepts search results only in tool results.

```json
{
  "role": "user",
  "content": [
    {
      "type": "search_result",
      "source": "https://docs.company.com/returns",
      "title": "Return Policy",
      "content": [{ "type": "text", "text": "Items can be returned within 30 days." }],
      "citations": { "enabled": true }
    },
    { "type": "text", "text": "How long do I have to return an item?" }
  ]
}
```